Temporarily active hooks are Claude Code hooks that activate conditionally by checking for a flag file or a configuration value. The plugin-dev hook-development skill lists four use cases for them: enabling strict validation only when needed, temporary debugging hooks, project-specific hook behavior, and feature flags for hooks. As a best practice, the skill recommends documenting the activation mechanism in the plugin README so users know how to enable or disable these hooks.